`input_examples` on a tool marked `defer_loading: true` is a supported combination in the Claude API. The field holds tool use examples, while the flag keeps the tool out of Claude's context until tool search discovers it. At the moment of discovery, the API expands the tool's definition and its `input_examples` together, so Claude receives both, and the application does no expansion of its own.